**Claude Desktop before 19.28495.1: widget calls to user-blocked tools**

Versions of Claude Desktop on 3P earlier than 19.28495.1 apply the user's own tool choices to MCP Apps, the interactive widgets that MCP servers can return. If the widget of a user-added local MCP server calls a tool that the user turned off or set to **Blocked**, these versions refuse the call, in addition to refusing calls to tools that the organization blocks. From 19.28495.1, in a Code session on the device or in WSL, the user's choice no longer stops the widget.